**Q: Our team wants to use the Oxford Economics plugin in Claude. I assume we ask Anthropic to switch on access for our organisation?**

The party to contact is Oxford Economics. The Claude marketplace listing for the Oxford Economics MCP connector tells organisations to contact Oxford Economics about upgrading their account for MCP access, and it gives this address: https://www.oxfordeconomics.com/ai-data-solutions/. The listing also has an "Add to Claude" link, but the question of upgrading your organisation's account for MCP access goes to Oxford Economics. The connector gives Claude access to Oxford Economics' research, reports, and economic data and forecasts.